**The web fetch tool in Claude Cowork**

The web fetch tool in Claude Cowork runs server-side. What it can reach is limited to two kinds of address: search results, and URLs that the user has shared. An organization's network egress permissions, set under **Code execution** in **Organization settings > Capabilities**, do not apply to web fetch on Team and Enterprise plans.